# Timeline: a cached prompt on Claude Fable 5.2 meets a refusal

An application sends Claude Fable 5.2 the same 200,000-token manual with each question and uses prompt caching, which lets repeated prompt content be written once and read again. Prices below are in USD, apply equally to Claude Mythos 5.2, and count only the manual's tokens.

**First request: the write.** The 5-minute cache charges $10 per million tokens for a write, which comes to $2.00 for the manual. Choosing the 1-hour cache, at $16 per million tokens, would make it $3.20.

**Following requests: the reads.** Each cache hit costs $0.20 per million tokens, or $0.04 for the manual. Refreshes count as cache reads too and have the same price. The rate is 0.025 times the $8 base input price, the multiplier that Claude Fable 5.1 and Claude Mythos 5.1 also use.

**A later request: the refusal.** Claude Fable 5.2 runs safety classifiers, and one question is declined. The HTTP status is 200, and the body includes this field:

```json
{"stop_reason": "refusal"}
```

Beside it, a `stop_details` object names the policy area that fired. Suppose that this refusal came before any output. Whether it is billed depends on its refusal category, and it counts against the rate limits in either case.

**The retry: the switch.** The application sends the refused request to another model. Switching models has a prompt-cache cost, and fallback credit refunds that cost.